**Two Helm installs, two log files, sixty seconds**

An engineer handling a compromised MCP tunnel in Claude Enterprise has a budget of 1 minute for saving logs, and must give every additional install its own output file. For the first Helm install, named `mcp-tunnel`, the file is `~/tunnel-logs.txt`. It's filled by appending, over two passes that set `--previous` to `false` and to `true`, the output of `kubectl logs`:

```bash
for p in false true; do
  (umask 077; kubectl logs -n mcp-tunnel -l app.kubernetes.io/instance=mcp-tunnel --previous=$p \
    --all-containers --prefix --timestamps --tail=-1 --ignore-errors --request-timeout=20s >> ~/tunnel-logs.txt)
done
```